Hoping for a shortcut, an engineer at a weather-data startup plans to work inside the first cluster's deployment folder and run only the final Helm command against a new cluster. The goal is to have both clusters carry Claude's calls to the forecast-query tools.

Adding a cluster to an existing Claude Enterprise MCP tunnel takes the whole Helm setup, followed from start to end in a new directory. The setup marks each step that differs for another install of an existing tunnel, so the engineer follows those marked variations along the way.

Two things come earlier. The new cluster meets the Helm prerequisites, including its IP allowlist entry and outbound connections. The engineer also chooses `gateway.replicaCount` (2 by default) so that all installs total at most three tunnel clients, and uses that count during the setup.